`team-chat-api/.env` and `chatbot-api/.env` are the two files that the Zoom plugin's team-chat deployment troubleshooting guide gives as its example of a split setup, meaning one with separate env files for environment variables. The guide names loading the wrong env file at runtime in such a setup as one reason a Zoom Team Chat integration can work locally but fail in production. The Zoom plugin is a partner-built Claude plugin in Anthropic's knowledge-work-plugins repository.